**`org_config_required_unavailable` vs `org_config_refused`?**

*Seeing both from a TypeScript Agent SDK service. What's the difference?*

The first is a failed load and the second is a refusal by Anthropic. Both are values of `startup_failure_reason`, the result field that says why Claude Code refused to start, and both require Agent SDK v0.3.293 or later.

`org_config_required_unavailable` means the session needs the organization's policies and managed settings before it can start, and they couldn't be loaded. A network failure or an Anthropic server error can cause this.

`org_config_refused` means Anthropic refused to provide the organization's policies and managed settings for this sign-in. Example causes are an expired sign-in, a revoked sign-in, or an organization that doesn't allow Claude Code for this account.